**`ids[]`: up to 100 lookups, silent omissions**

`ids[]` query parameters turn the Claude Files API list endpoint into a batch lookup: one request can name as many as 100 file IDs, with no paging through other uploads. A bad ID does not fail the request. When an ID doesn't resolve to a file in your workspace, the response's `data` simply lacks it and no error is returned. Comparing the IDs that came back against the IDs that were sent is the way to identify the missing ones.